**On-call runbook: a Claude Enterprise MCP tunnel secret turns up where it shouldn't**

Use this entry when a secret of an MCP tunnel, the link between Anthropic and the proxy in front of your MCP servers, appears in a repository, a log, or a chat.

**Step 1: Inventory everything that could be exposed.** Look for the connect token, the setup token, the private key of the tunnel's certificate authority (CA), and the private key of the proxy's server certificate. Ask whether an Owner's account is involved too.

**Step 2: Work out what the combination allows.**

- *Connect token plus setup token.* The holder can add a CA of their own. They can then run a proxy that Anthropic trusts and read your requests, including the OAuth tokens in them.
- *Connect token plus a private key.* Either key is sufficient, the CA's or the server certificate's. The holder can impersonate your proxy and read requests and OAuth tokens. The tunnel's TLS session doesn't stop an impersonator.

**Step 3: Choose the procedure.**

- One kind of token only, connect or setup: respond to a token leak.
- Both tokens, a private key, or an Owner's account: respond to a compromise.

A private key calls for the compromise procedure even when you found no token beside it. For example, a backup archive that contains the server certificate's key and nothing else goes to the compromise procedure.

**Step 4: Check the setup token's status.** It should have been revoked when setup finished. Helm and Docker Compose deployments each have their own revocation steps, so follow the ones for your install if the token is still active.